# The three MCP SDK tiers

The Model Context Protocol (MCP) sorts its SDKs into three tiers that describe how completely each one implements the specification and what maintenance it commits to.

**Tier 1, Fully Supported.** An SDK at this level implements every non-experimental feature of the protocol. The word "every" includes optional capabilities, so sampling and elicitation are both expected.

**Tier 2, Commitment to Full Support.** These SDKs are actively maintained and are working toward full support of the specification.

**Tier 3, Experimental.** This tier holds SDKs that are experimental, partially implemented or specialized. It sets no minimum conformance test pass rate and no minimum for documentation. It makes no timeline commitment for new protocol features and has no requirement for issue triage or for resolving critical bugs. A stable release, a dependency policy and a roadmap are all unnecessary at Tier 3.

One category sits outside the whole scheme. Experimental features and protocol extensions, such as Tasks and MCP Apps, are not required at any tier. It helps to keep this apart from optional capabilities: a Tier 1 SDK without elicitation falls short of its tier, while a Tier 1 SDK without MCP Apps does not.

## Who runs the system

The tiers came into being through SEP-1730. SEP stands for Specification Enhancement Proposal, and changes to the tiers are made through a Process SEP. Operating them is the job of the SDK Working Group. To learn where a particular SDK stands today, look at the MCP SDKs page, which shows each SDK's current tier.